Ending a Claude Desktop outage workaround means handing control back to the recovered bootstrap server, the endpoint that delivers per-user configuration. The inference keys come out of the device profile, users restart the app, and any temporary credential made for that profile gets revoked last. The profile change that has to accompany the removal of those keys, ahead of the restart, is returning `bootstrapEnabled` from `false` to `true`.